A paragraph of notes under the frontmatter gets one kind of Markdown resource file rejected by `ant apply`, because that Claude API resource has no text field for the prose to fill. The same kind is also minimal in its fields: a `display_name`, plus `metadata` if you want it, and nothing else. It needs `ant` CLI 1.34.0 or later, although the command itself works from 1.30.0. This resource is the vault, declared as a YAML file in `vaults/`.